An organization drawing up its Claude Enterprise connector list is deciding which tools and data sources Claude can reach. A matching decision exists for the network: which domains Claude Code may reach. The two belong in one discussion. On the network side, the platform lead records the answer as allowed domains in Claude Code's managed settings, which together make up Claude Code's network reach.